# Rules with reasons: Enterprise Frontier Safeguards when the BAA doesn't rely on Legacy ZDR

These rules apply to a company on Claude Platform that has a Business Associate Agreement (BAA) and Legacy Zero Data Retention (ZDR), where the BAA coverage doesn't rely on Legacy ZDR. The company wants Enterprise Frontier Safeguards (EFS), which is in beta. PHI stands for protected health information.

**Confirm the premise.** Check the HIPAA Implementation Guide (https://trust.anthropic.com/resources) for what the BAA covers, because the place for PHI workloads differs if coverage does rely on Legacy ZDR.

**Run EFS in a new organization.** Having Legacy ZDR calls for a new one even though coverage doesn't depend on it. Speak to the Anthropic account team about it before accepting the terms.

**Put PHI workloads in a separate organization with HIPAA readiness on.** They can't share the EFS organization. An organization confirmed in the Verification Portal as not processing PHI gets a no-PHI record, kept by Anthropic. The record keeps PHI out of that entire organization and blocks HIPAA readiness there.

**Keep the no-PHI record off the current organization.** That organization might already hold PHI. Three actions are therefore off limits:

- answering No to its PHI question
- linking it from another organization
- requesting the record

**Don't count on removing the record later.** Nobody in the company can delete it; removal is done only by Anthropic support. It carries risk too, since it can end the organization's access to EFS and make API requests from that organization fail.